A technical writer has turned on several skills and plugins on his claude.ai account and wants the same ones when he works in the terminal. Claude Code 2.1.275 added syncing that brings the skills and plugins enabled on a claude.ai account to terminal sessions signed in with that account. Each kind has its own opt-out setting:

```
syncClaudeAiSkills: false
syncClaudeAiPlugins: false
```

Editing a synced skill locally needs care, because a change to a file in the synced account-skills folder is not saved to the account. Version 2.1.275 improved the Write and Edit tool results for files in that folder: they now say that the change is not saved to the account and explain how to save it.